Work per task can be counted in output tokens and in cache reads, the prompt tokens that a request reads back from the prompt cache. On Anthropic's SWE-bench Pro coding subset (478 problems), one Claude Platform configuration used a little over half the output tokens and a little over a third of the cache reads of Claude Sonnet 5.5 at its default `high` effort. That lighter configuration was Claude Opus 5.5 with effort, the cost-for-intelligence setting, turned down to `low`.